**Decision Guide: Sending a Whole Codebase to Claude Sonnet 4 (Terms Announced August 2025)**

These questions help a development team weigh the 1M token context window, also called long context, that Anthropic announced for Claude Sonnet 4 on August 12, 2025.

**1. Does the task depend on the whole system?** Anthropic presented large-scale code analysis as a use for long context. With source files, tests and documentation loaded together, it said, Claude Sonnet 4 can understand project architecture, find cross-file dependencies and suggest improvements that take the complete design into account.

**2. Is access available?** Long context launched as a public beta. On the Claude Developer Platform, it was offered at announcement to customers with Tier 4 and custom rate limits, and wider availability was to follow over the coming weeks. The beta was also offered in Amazon Bedrock and on Google Cloud's Vertex AI, the latter announced in an update of August 26, 2025.

**3. Will the prompt pass 200K tokens?** On the Anthropic API, prompts of 200K tokens or fewer cost $3 per million input tokens and $15 per million output tokens. Above 200K, the rates were $6 for input and $22.50 for output, an increase that Anthropic tied to greater computational requirements.

**4. What did a customer report?** Bolt.new integrates Claude into its browser-based development platform. Its CEO and Co-founder, Eric Simons, said that Claude Sonnet 4 remained the company's go-to model for code generation workflows and consistently outperformed other leading models in production. He added that the 1M window let developers take on significantly larger projects with accuracy kept high. These are Bolt.new's own statements about its experience.